**Doesn't Claude Code skip everything in `.gitignore`? I was sure it did, yet Claude's file matches include my ignored build output.**

The Glob tool doesn't skip those files by default. It returns every file that matches the pattern, gitignored or not. To have Glob honor your `.gitignore` patterns, set `CLAUDE_CODE_GLOB_NO_IGNORE` to `false`:

```bash
export CLAUDE_CODE_GLOB_NO_IGNORE=false
claude
```

Watch the double negative in the name: `false` is the value that switches the ignoring on. The variable has no effect on `@` file autocomplete in Claude Code. Autocomplete is controlled separately through its own `respectGitignore` setting, so look there if that is the list you want to change.